The `OTEL_LOGS_EXPORTER` variable can stop a self-hosted Claude Managed Agents server from starting on release 0.20.0. The server starts with `otlp`, `console`, or `none`, and any other value prevents startup. Release 0.18.0 ignores the variable, so a value that did nothing there takes effect after the upgrade. Unless you want to export the server log, unset it. Take care with `otlp` in particular: it delivers the log to your OpenTelemetry collector, and the lines can identify people.